**Pull request review: an eval for a Claude summarizer**

*The change.* A contributor adds an eval, meaning a test set with a runner and a grader, for a Python service that summarizes meeting notes with Claude. The pull request brings in a new evaluation framework with its own directory layout and configuration format. The repository already tests everything with pytest.

*Comment 1, on the framework.* Please remove it. An eval for a Claude app should not impose a framework on the project. Read how this codebase is organized and fit the eval into that structure.

*Comment 2, on the runner.* The runner is the code that executes the app on each input. The common choice is a plain Python script, and a CLI or a pytest suite is just as valid when it matches the stack. Since this repository is built around pytest, a pytest suite is the natural fit here.

*Comment 3, on where the effort went.* Most of the diff deals with the eval's shape, which matters much less than two reactions from the service's owner. She should look at the inputs and say that those are the cases she cares about, then look at the grades and agree that they measure the right thing. The description doesn't show that she has seen either.

*Comment 4, on approval.* The standard to meet is an eval that could be used to make deploy decisions. Until the owner has accepted the inputs and the grading, nobody can rely on the score to ship or hold a release. Requesting changes.